**Fact sheet: availability of self-hosted workers for Claude Managed Agents**

Self-hosted workers are processes that you run to claim Managed Agents sessions and execute them on your own hosts.

| Item | Value |
| --- | --- |
| Status | Beta |
| Beta header | `managed-agents-2026-04-01` |
| Platforms | Claude API (beta), Claude Platform on AWS (beta) |
| ZDR | Not eligible, apart from self-hosted Managed Agents under Legacy ZDR |
| Transcripts | Kept until you delete them, since sessions are stateful resources |

**Supported models, by family**

- Fable: `claude-fable-5-2`, `claude-fable-5-1`, `claude-fable-5`
- Mythos: `claude-mythos-5-2`, `claude-mythos-5-1`, `claude-mythos-5`, `claude-mythos-preview`
- Opus: `claude-opus-5-6`, `claude-opus-5-5`, `claude-opus-5`, `claude-opus-4-8`, `claude-opus-4-7`, `claude-opus-4-6`, `claude-opus-4-5-20251101`
- Sonnet: `claude-sonnet-5-6`, `claude-sonnet-5-5`, `claude-sonnet-5`, `claude-sonnet-4-6`
- Haiku: `claude-haiku-5-5`, `claude-haiku-4-5-20251001`

**Starting configuration**

The self-hosted sandboxes quickstart sets up one `ant` CLI worker. That worker never stops polling, and every session it claims runs inside the same process. In deployment terms this is always-on claiming paired with in-process execution. Any deployment answers those same two questions: how the worker claims work, and where each session runs.

**Exception for Google Cloud**

Teams on Claude Models on Google Cloud (Anthropic managed) should use neither the `ant` CLI worker nor the Python, TypeScript or Go SDK workers. They write a worker of their own. A custom worker calls the Environments Work endpoints directly.